Luca maintains a database that mirrors his company's Claude settings. His sync code stores every returned object under its `id`, and it crashes on the response it gets after listing a workspace on a telemetry destination, because that field is missing.

Nothing is wrong with the response. In the Claude API, the Add a Telemetry Destination Workspace endpoint returns a `TelemetryDestinationWorkspace` object, which stands for one workspace on a destination's workspace list, and this object has no `id`. Two of its fields identify it together: `telemetry_destination_id` (`tdst_...`) and `workspace_id` (`wrkspc_...`).

The fix for Luca is a composite key. He defines the table's primary key as the pair of those two columns and stores the remaining fields, `type` and `created_at`, next to them. His code then looks entries up by destination and workspace together.